A working group drafting an optional add-on for the Model Context Protocol (MCP) is stuck in an argument. One member wants date-stamped releases, another wants numbered ones, and Tomasz has been searching for the official rule that would settle it.

SEP-2133, the MCP extensions proposal created 2025-01-21, offers no such rule. It says that extensions, meaning optional additions that define capabilities beyond the core protocol, SHOULD be versioned. It then leaves the exact versioning approach unspecified. The group is therefore expected to version its extension, but the proposal does not pick the scheme for them.

The extension's version also need not track the core protocol's version, since the proposal keeps the two separate to allow faster iteration. SEP-2133 is a historical record of the accepted design, so Tomasz should check the current MCP specification for any later requirements.